**Is the spinner the only status line a Claude Code mod can change?**

I thought so, but I'd love to customize the hint under the prompt and the line at the end of a turn as well.

**Answer:** The spinner is one of six status-line render sites, and a mod redraws any of them by filtering its `ui.render` hook on the name, as in `{ component: 'PromptHint' }`.

Three belong to a turn: `Spinner` is the line that animates while Claude works, `ToolProgress` is a running tool's live progress line, and `TurnDuration` is the line that closes a turn.

The other three are `InfoNotice`, the status lines under the logo; `SessionMode`, the mode labels in the footer; and `PromptHint`, the hint line under the prompt.